**Changing or hiding assistant text as it is shown**

Some applications want assistant messages to appear in an altered form, or not to appear at all. The Claude Agent SDK for TypeScript handles this with a hook that acts on assistant message text as it is displayed, either transforming the text or hiding it. Release 0.3.152 introduced the hook event for this purpose under the name `MessageDisplay`.